A deployment pipeline at a recruiting software company marks a rollout complete when Anthropic's record of its bucket shows `active` and the workspace settings read back correctly. The developer treats those signals as proof that data is flowing.

Neither signal proves it. For customer-owned storage in Enterprise Frontier Safeguards (EFS, in beta), an Admin API attach takes effect after a delay, and neither the `active` status nor reading the workspace back shows that it has. The evidence is in the bucket: new objects arriving under `slab/` or `safeguards-data/slab/`, prefixes where Anthropic writes Sealed Safety Data. The pipeline should send test requests with no sensitive data and watch those prefixes.

Shared buckets are the exception. When another workspace already sends data there, new objects don't show that this attach took effect, so ask your Anthropic account team before sending real traffic.